Long tool arguments, such as the full text of a file, can reach a Python client piece by piece while Claude generates them. A developer who wants this accepts a trade: the Claude API stops validating input for that tool on the server, and the application has to check the parsed arguments itself before executing anything. The switch goes on the user-defined tool's own dict, as a sibling of `name`, `description` and `input_schema`, and it is written `"eager_input_streaming": True`.

```python
tool = {
    "name": "write_file",
    "description": "Write text to a file at the given path",
    "input_schema": {
        "type": "object",
        "properties": {"path": {"type": "string"}, "contents": {"type": "string"}},
        "required": ["path", "contents"],
    },
    "eager_input_streaming": True,
}
```